**Q: If I'm reviewing a model Claude built with the dcf-model skill, which mistakes does the skill itself rank at the top?**

The dcf-model skill in Anthropic's financial-services repository gives a top 5 errors summary for discounted cash flow (DCF) models, each with a fix:

1. **Formula row references off:** define all row positions before writing formulas.
2. **Missing cell comments:** add comments as cells are created, not at the end.
3. **Simplified sensitivity tables:** populate all cells with full DCF recalculation formulas, not approximations.
4. **Scenario block references wrong:** make sure IF formulas pull from the correct Bear/Base/Bull blocks.
5. **No borders:** add professional section borders for a client-ready appearance.

The list isn't exhaustive. The skill also warns about errors in WACC calculation, growth assumptions, terminal value and cash flow projection.